Hana sets up laptops for new hires at a logistics company that reaches Claude through Amazon Bedrock. A new analyst's freshly installed Claude Code takes over the whole terminal window on first launch, and a longtime colleague says he got a prompt asking whether to switch to that view. Hana wonders whether something is misconfigured.

Both experiences match Claude Code 2.1.239. That version added the one-time fullscreen renderer offer on Bedrock, Vertex, Foundry and other setups that had previously been excluded from it. The colleague saw this offer, which appears once. The same release made new installs on those setups start in fullscreen, which explains the analyst's first launch.

Hana can tell her team that on Bedrock, Vertex or Foundry, 2.1.239 brings the single offer, and a new install begins in fullscreen.